Once a forward proxy inspects every connection of a Claude Enterprise MCP tunnel stack, it can read your tunnel hostnames and two tunnel tokens. The danger lies in the pair, since a party holding both can pose as the stack's proxy. One of the two is the connect token. The other is the setup token, and that is the one to revoke when setup completes.